**Which attributes of my Anthropic agent resources are worth putting in outputs?**

*We tweak the agent weekly, and a separate service starts the sessions.*

Start with the two IDs that a Claude Managed Agents session needs: the `id` of your `anthropic_beta_agent` and the `id` of your `anthropic_beta_environment`. Given your weekly edits, `version` matters too. With the Anthropic Terraform provider (beta), every change to an agent publishes a new server-side version, and the resource exports `version` so that you can pin to a specific one.

For an agent labeled `assistant` and an environment labeled `sandbox`:

```hcl
output "agent_id" {
  value = anthropic_beta_agent.assistant.id
}

output "agent_version" {
  value = anthropic_beta_agent.assistant.version
}

output "environment_id" {
  value = anthropic_beta_environment.sandbox.id
}
```